**I'm new to this. If I upload a CSV from my accounting software and the column titles are a bit odd, will Claude check with me before it runs the cash forecast?**

Yes, that is what the cash-flow-snapshot skill in Anthropic's Small Business plugin instructs. Claude first fuzzy-matches the column headers, meaning it accepts close variants instead of demanding exact names:

- date → transaction date → txn date
- amount → debit/credit
- type → category → account type

It then shows you the header row and confirms the mapping before computing anything. The skill's gotchas file gives the reasoning in its own words: "one question beats a silent wrong forecast."